**To save context I summarize old turns and keep the last few verbatim. Since those are untouched, their thinking blocks should be OK?**

They aren't, on Claude models with preserved thinking such as Claude Fable 5.2. The prefix check compares everything ahead of each returned thinking block, and the older turns are part of that. Once you trim, collapse, or summarize them, the thinking in the recent turns follows changed content, even though those turns are themselves unchanged. Two fixes are available. You can let the Claude API write the summary rather than producing it in your own code. Or you can continue shortening the history yourself and remove the thinking blocks from the turns that you keep.